One of the background jobs that Tomasz, a DevOps engineer, gave Claude Code has paused with a question. He expects a one-line answer to unblock it and has no wish to read the whole conversation.

The peek panel in Claude Code's agent view suits this. Agent view is the research-preview screen, opened with `claude agents`, that lists background sessions as rows. Tomasz selects the waiting row with the arrow keys and presses `Space`. The panel shows the question the session is waiting on, or its most recent output, rather than the full transcript.

He types his reply there and presses `Enter`. The message goes to that session, and he stays in agent view, ready to check the next row. These keyboard shortcuts may change while the feature is in preview.